Who decides whether an MCP call in Claude Managed Agents (beta) runs in the extended form that can outlast the normal MCP tool time limit? The MCP server does. It can make that choice only under three conditions: the session has async tools, the server supports protocol version `2026-07-28`, and the server supports the MCP Tasks extension. A call that the server chooses to run this way is known as an MCP Task.